**Line-by-line commentary: the end of one turn in an advisor loop (Python SDK)**

In the Claude Messages API's beta advisor tool (type `advisor_20260301`, header `advisor-tool-2026-03-01`), an executor model can call a more capable advisor model. The code below runs after a response stops with `tool_use`. It returns tool output and, if needed, reminds a Haiku executor such as `claude-haiku-5-5` to consult the advisor. Here `turn` counts assistant turns from 1, and `advisor_called` is true once any response has included an advisor call.

```python
NUDGE_TURN = 2
NUDGE_TEXT = (
    "You have not consulted the advisor yet. If the task has a non-obvious "
    "design decision or a failure mode you haven't ruled out, call advisor "
    "now before committing to an approach."
)

results = [
    {"type": "tool_result", "tool_use_id": block.id, "content": "Replace with your tool output."}
    for block in response.content
    if block.type == "tool_use"
]
if results:
    messages.append({"role": "user", "content": results})
if turn == NUDGE_TURN - 1 and not advisor_called:
    messages.append({"role": "user", "content": NUDGE_TEXT})
```

**The comprehension.** Every `tool_use` block gets one `tool_result`, matched by `tool_use_id`, and all of them travel together in one user message.

**The text.** The reminder is conditional. It asks for a consult only when a design choice is non-obvious or a failure mode remains open, and it asks before the executor settles on an approach.

**The subtraction.** `NUDGE_TURN` names the assistant turn the reminder precedes, so the append happens after the previous turn. With 2, it follows turn 1, usually once the executor has oriented itself but has not yet committed.

**The second `append`.** Two user messages in a row are valid. In Anthropic's testing on Claude Haiku 4.5 and Sonnet executors, a separate message behaved the same as a sibling block beside the tool results, and it keeps the reminder from reading as tool output.